**Could a customer use EFS Transcripts as a full conversation log?** They hold their own bucket and are hoping to browse everything their users sent through our Claude-based platform.

That won't work, because Transcripts don't cover all traffic. In Enterprise Frontier Safeguards (EFS), Transcripts are readable copies of prompts and responses, and the team of the customer who holds the bucket can read them. The bucket receives a Transcript only for a request that leads to a Safety Case. A request that leads to no Safety Case produces no Transcript in that bucket. For the requests that do qualify, the Transcript shows Claude's responses, tool calls with their results, and user messages, including any text that your platform added to those messages.